A developer building a sprint-planning assistant wants Claude to use the actions offered by a hosted issue tracker, and has listed the tracker's address but not which actions Claude may use.

The MCP connector, a beta Messages API feature that reaches remote Model Context Protocol servers without a separate client, needs two pieces. The `mcp_servers` array holds connection details. An MCP toolset (MCPToolset), placed in the `tools` array, controls which of the server's tools are enabled and how they are configured. Two toolset fields are required: `type` must be `mcp_toolset`, and `mcp_server_name` must equal a name from `mcp_servers`. In the Python SDK:

```python
client = anthropic.Anthropic()

response = client.beta.messages.create(
    model="claude-opus-5-6",
    max_tokens=1000,
    messages=[{"role": "user", "content": "What's blocking the release?"}],
    mcp_servers=[
        {"type": "url", "url": "https://example.com/sse", "name": "tracker-mcp"}
    ],
    tools=[{"type": "mcp_toolset", "mcp_server_name": "tracker-mcp"}],
    betas=["mcp-client-2025-11-20"],
)
```